**A family-tree agent that chases every cousin**

A genealogy service has a Claude API agent that searches parish records and assembles a family history. Some jobs wander into distant branches, and the developer's fix is a script that kills any run that gets expensive, which leaves customers with half a tree.

A task budget fits better. It is a token allowance that the model can see, so it paces its work against it, and that pacing makes it the budget control that lowers cost per task. The budget is advisory: it steers the model and does not halt it. The developer should therefore compare real token use against the budget on this workload to verify adherence. Tighter budgets also cost some pass rate, so the change belongs on an eval. Task budgets are in beta, carry a streaming requirement and are not available on every current model.